**I've noticed `:master` scopes all over the Zoom Phone tables, but they seem rare for Zoom Workspaces, maybe just two endpoints. True?**

True. Among the Workspaces endpoints in the Zoom plugin's granular-scopes reference, in Anthropic's knowledge-work-plugins repository, exactly two list a scope with the `:master` suffix. Update workspace settings takes `workspace:update:setting:admin` or `workspace:update:setting:master`. List workspace reservation questionnaires takes `workspace:read:reservation:admin` or `workspace:read:reservation:master`. Neither of those two is shown with a plain, unsuffixed scope. Every other Workspaces endpoint is listed either with `:admin` alone or with a plain scope plus its `:admin` variant.